**Choosing a skill in the Legal Clinic plugin**

The Claude marketplace listing for the Legal Clinic plugin names skills that include build-guide, client-comms-log, client-intake, client-letter, cold-start-interview and customize. The questions below point to four of them.

**Does something routine need to go out to a client?** Use client-letter. It builds correspondence from templates, for example an appointment confirmation, a request for documents or a short "we filed it" update. Plain language, required elements and supervision routing are part of the skill. Substantive advice falls outside it.

**Has a communication with a client already taken place?** Record it with client-comms-log. The medium may be a call, an email, a text, a letter, an in-person exchange or a voicemail. The skill adds a dated entry to an append-only record kept for that case, noting direction, medium, summary and action items. It is described as working alongside /client-letter.

**Is a single clinic setting out of date?** Turn to customize, which guides a user through changes to the legal clinic profile. The clinic profile, jurisdiction, supervision style and practice-area templates are among the things it adjusts. It lets one thing change without a repeat of the full cold-start interview, the clinic setup handled by cold-start-interview.

**Should the skills that students use behave in a particular way for a practice area?** That is the task of build-guide. It helps a clinic supervisor write a practice-area guide, a document that configures the student-facing skills. The guide addresses intake questions, review gates, cross-plugin checks and the pedagogy posture, which is set to assist, guide or teach.